**Q: We launch Friday. Can I submit our Claude Linked billing app Thursday night?**

That's risky. Publishing a Linked billing app (part of Claude Platform OAuth, which is in beta) can require a DNS TXT record proving that you control the app's domain, and a DNS change can take up to 48 hours to take effect. Unless Anthropic invoices your organization for API usage, the app also goes through Anthropic's review after you submit.

You can get the DNS work moving now. Open the app's page in the Claude Console and find the **Prove your domain** step in the checklist. It lets you set the app's homepage and obtain the record before you're ready to publish.